**Q: I'm brand new to MCP apps. Where does my widget actually run, and why do things break without telling me?**

An MCP-app widget, the interactive UI an MCP server renders inline in chat, runs inside a sandboxed `<iframe>` in the host application, such as Claude Desktop or claude.ai. The iframe's sandbox attributes and its CSP (Content Security Policy) attributes limit what the widget is allowed to do. The iframe-sandbox reference of the `build-mcp-app` skill, part of Anthropic's `mcp-server-dev` plugin, catalogs the resulting problems and states that every one it lists was observed failing with a silent blank iframe until the fix was applied. The failures seem quiet because the error shows up only in the iframe's own devtools console, not in the host's console.